# Worked example: fixing a Plugin's organization-wide setting in Claude Enterprise

An administrator of a Claude Enterprise organization manages an organization-owned Plugin, `plugin_01JyHfbRkZvD1gW7oTqXc3Ne`, which inherits its installation setting from its marketplace's default. She wants the Plugin to hold an organization-wide setting of its own. The tool for this is the Set Plugin Installation Setting endpoint of the Claude Plugins API. (Claude Console organizations and organizations with HIPAA readiness enabled lack this API.)

To make the Plugin required across the organization, she runs:

```bash
PLUGIN_ID=plugin_01JyHfbRkZvD1gW7oTqXc3Ne
TARGET=organization
curl https://api.anthropic.com/v1/organizations/plugins/$PLUGIN_ID/installation_settings/$TARGET \
    -H 'Content-Type: application/json' \
    -H 'anthropic-version: 2026-10-21' \
    -H "Authorization: Bearer $ANTHROPIC_API_KEY" \
    -d '{"installation_preference": "required"}'
```

Because the target is `organization`, the Plugin no longer inherits the marketplace default. That would be true even if the default had already been `required`.

Later she decides on `auto_install` and repeats the call with that value in the body. A 200 response for an `organization` target that holds `auto_install` has this shape (the timestamps are sample values):

```json
{
  "created_at": "2026-03-14T09:26:53.589793Z",
  "installation_preference": "auto_install",
  "plugin_id": "plugin_01JyHfbRkZvD1gW7oTqXc3Ne",
  "target": {
    "type": "organization"
  },
  "type": "plugin_installation_setting",
  "updated_at": "2026-03-14T09:26:53.589793Z"
}
```

The body is a `PluginInstallationSetting` object. It contains `created_at`, `installation_preference`, `plugin_id`, `target`, `type` and `updated_at`, and it has no `id` field, since `plugin_id` and the target locate the setting. In the URL the target is the plain string `organization`, while the response reports it as the object `{"type": "organization"}`.